**The old ID and tokens end when you widen a billing-only link**

Say your app linked a customer's Claude organization last month with the `billing:attribution` scope alone, and today the customer approves a broader request. The connection ID and OAuth tokens from last month now belong to a connection that the code exchange has ended. A new connection took its place, and both its ID and its tokens need to go into your storage. This replacement is how Linked billing (beta) on Claude Platform handles the addition of `offline_access`, as it does any change of scopes.